Sampling controls are something to search for before moving Claude API code from `anthropic` Python SDK 0.x to 1.x, because the 1.x signatures no longer list them and Python answers with a `TypeError`. The names to find are `temperature`, `top_p` and `top_k`. They break on `create()`, `stream()` and `parse()` under both `client.messages` and `client.beta.messages`, and on the beta tool runner. In the ordinary case each one is removed.

```python
# Raises TypeError on 1.x
client.beta.messages.tool_runner(..., temperature=0.5)

# Works once the argument is deleted
client.beta.messages.tool_runner(...)
```